**Best Practices Summary for slash command frontmatter**

The "Best Practices Summary" in the plugin-dev frontmatter reference gives seven rules for Claude Code slash commands. Start minimal, adding frontmatter only when needed. Always use `argument-hint` when a command has arguments. Use the most restrictive `allowed-tools` that works. For the `model` field, use `haiku` for speed and `opus` for complexity. Use `disable-model-invocation` only when necessary. Write clear descriptions that make commands discoverable in `/help`. Test thoroughly to verify that the frontmatter works as expected.